**My git credential helper pops up asking for a password on HTTPS. I assumed that if Claude Code's auto-update hit that on our private marketplace, I'd see an error and my plugins would break. True?**

Neither happens. Background auto-update, Claude Code's unattended refresh of marketplaces and plugins after a session starts, never prompts, so a helper that needs to ask you something can't answer. The update fails quietly, the marketplace checkout already on your machine stays in place, and your plugins keep working from the last synced state. The practical downside is that you stop receiving changes without an obvious signal. Signing in so the helper stores a credential for the host lets the background check authenticate.